`tools`, `allowed_tools`, `max_turns` and `max_budget_usd` are the Claude Agent SDK settings that bound an unattended agent, as used in the Claude Cookbook's Python scheduled repository reviewer. `tools` and `allowed_tools` decide what exists for the agent and what runs unprompted. `max_turns` caps the loop, and `max_budget_usd` caps the spend. With all four set, a scheduled run can only misbehave within limits you chose.